Several times a week, Aisha's release team asks Claude in Slack to push a build to their staging cluster, and the step keeps getting halted. She wants that one job to go through while everything else stays under review.

Claude Tag handles this with an auto mode allow rule. Sessions run in auto mode, where a permission checker reviews each action Claude is about to take and can flag or stop it. An allow rule pre-approves one action in a scope's sessions (a scope is a channel, a workspace, or the whole organization), so Claude runs it there without the checker stopping it. Every other action is still reviewed.

Once added, the rule lets Claude run the actions it names in every channel the scope covers, with nobody approving them in the moment. Aisha should keep it narrow and put it on the release channel alone.